Devraj is a legal operations engineer. Some of his lawyers want AI help at their desks, while the operations group wants the same help to run inside the workflow system the company already maintains. He does not want to keep two versions that drift apart.

Claude for Legal, the anthropics/claude-for-legal repository of legal agents, skills and data connectors, ships everything "two ways from one source." The first way is to install it as a plugin for Claude Cowork or Claude Code. The second is to deploy it through the Claude Managed Agents API behind an organization's own workflow engine. Both routes use the same system prompt and the same skills, so the decision is only about where it runs. Devraj can give the lawyers the plugin and put the Managed Agents deployment behind his engine.